**My `helm upgrade` of a Claude Enterprise MCP tunnel just failed. How do I know whether removing the release is appropriate?**

For a failed upgrade it isn't. Leave the release installed and run the identical `helm upgrade` once more.

Removal is meant for a first install that failed, which the release history reveals:

```bash
helm history mcp-tunnel -n mcp-tunnel
```

When the only entry is a failed revision 1, uninstall and then install the chart again:

```bash
helm uninstall mcp-tunnel -n mcp-tunnel
```

That command keeps the `mcp-tunnel` Secret. Keep it yourself as well, because it can hold a certificate authority already on the tunnel. Substitute your install's name if it isn't `mcp-tunnel`. On research preview tunnels, this applies to release 3.0.0 or later only.